Thirty days or more of activity history, kept on a rolling basis, is what Anthropic advises for Claude in Microsoft Foundry, as a way to see how usage behaves and to look into possible problems. Collecting that history exposes no content to Anthropic or Microsoft past what is necessary for billing and operating the service. The setup happens in the customer's Azure subscription, through Azure's logging services.